A developer of a warehouse scheduling assistant has written a custom tool named `ask_expert`, with a description, an input schema and a handler that calls a smarter model. She wants to replace it with something built in.

The Claude API offers the advisor tool (beta), a server-side tool that lets the request's faster, lower-cost model (the executor) consult a higher-intelligence model (the advisor) for planning guidance mid-generation. Its basic definition has three fields:

```json
{
  "type": "advisor_20260301",
  "name": "advisor",
  "model": "claude-opus-5-6"
}
```

The `type` is `advisor_20260301` and the `name` is `advisor`. The `model` field names the advisor, here Claude Opus 5.6. The scheduling assistant's working model stays in the top-level `model` of the request, and the advisor must be at least as capable as that model.